**How to fill in the stoppage fields of a downtime record**

In the claude-for-manufacturing plugin (GitHub repository anthropics/claude-plugins-official), the `breakdown-diagnosis` skill hands a downtime record to `daily-production-report`. These steps cover the part of the record that describes the stoppage, under contract version 3.

1. **Supply every required field.** These are `contract_version` (an integer), `site`, `asset_id`, `asset_id_verbatim`, `started_at`, `production_day`, `source_system` and `source_ref`. The normalized `asset_id` travels with `asset_id_verbatim`, which keeps the asset name as originally written.
2. **Give the start time a zone.** `started_at` is a timestamp with a zone, and naive timestamps are not allowed. Set `production_day` to the date that the stoppage belongs to under the cross-midnight rule.
3. **State where the row came from.** Write `breakdown_diagnosis` in `source_system` for a record produced by a diagnosis. Export rows carry `mes_export` or `historian_export` instead.
4. **Handle the four fields whose behavior is marked "Degrades".** A null `ended_at` means the machine is still down, not that the stoppage had zero duration. `duration_minutes` is an integer or null. `reason_code` holds the plant's own code, which is not remapped to a canonical set. `shift` is resolved against the site's shift pattern and day boundary.
5. **Record the interrupted job, when it is known.** The optional `production_wo` is the normalized production work order that the stoppage interrupted. It is paired with `production_wo_verbatim`, which is null whenever `production_wo` is null.
6. **Keep the maintenance ticket out of those fields.** A maintenance ticket, if one exists, goes in the optional diagnosis field `maintenance_wo`, which is never named `work_order`.